**Switching to another conversation inside Claude Code**

A user who is in the middle of one Claude Code conversation may want to move over to a different one, for example to return to an earlier refactoring discussion. Version 1.0.27, dated June 18, 2025, made that switch possible inside Claude Code itself through a new slash command. Its name is `/resume`.